**Allowed-host entries ending in `:22` on Claude Desktop 3P**

An entry ending in `:22` in the list of allowed hosts (`allowedEgressHosts`) needs attention on Claude Desktop on third-party (3P) when it is for Azure DevOps or AWS CodeCommit. Git over SSH will stop working with both services in chats and tasks, so users are switching their clones to `https://` URLs. For such an entry, the administrator should allow the service's HTTPS host on port 443.